**If I force-logout a Claude Enterprise user, are they locked out?**

*I need someone gone for good. Is the sign-out call enough?*

It isn't. The Admin API's sign-out-everywhere operation (in beta), `POST /v1/organizations/users/{user_id}/sign_out`, ends the member's sign-in sessions, trusted devices, and OAuth tokens for your organization. Nothing in it stops the person from signing in again immediately.

Lasting exclusion takes one of two actions. You can remove the member with `DELETE /v1/organizations/users/{user_id}`, or, where your organization requires single sign-on, you can disable their account in the identity provider. Note that API removal returns 400 if SCIM provisioning manages membership. Disabling alone might leave open sessions alive, so sign the person out of the identity provider and then Claude beforehand.